**Decision guide: writing section 9.4.6 with or without interim analyses**

An interim analysis examines trial data before the study ends. The clinical-trial-protocol skill in Anthropic's life-sciences repository offers two versions of section 9.4.6, Planned Interim Analyses, and the choice depends on whether such looks are planned.

*If interim analyses are planned,* the protocol states their purpose, timing and number. The Data and Safety Monitoring Board (DSMB) conducts them, investigators and the sponsor stay blinded, and the DSMB recommends continuing, modifying or terminating the trial. The method depends on the question being asked:

- Efficacy uses a group sequential design with O'Brien-Fleming or Lan-DeMets alpha spending, which maintains overall alpha at 0.05.
- Futility uses a conditional power approach, and the trial stops if conditional power falls below a chosen threshold, with 20% given as an example.
- Safety relies on DSMB review of unblinded data and has no formal boundary.

Confidence intervals and p-values are adjusted for the multiple looks, and estimates are adjusted for early stopping bias if applicable. A trial that stops early must report the reason, the results and the analyses conducted.

*If no interim analyses are planned,* the protocol says that there are no formal efficacy or futility analyses and that the study runs to full enrollment unless safety concerns arise. Safety oversight still continues. Investigators monitor safety continuously, and a DSMB or safety monitoring committee (SMC) reviews aggregate data at a frequency the protocol specifies. The DSMB operates under a charter and may recommend termination.